**Our team pulls data from Fusion and Essbase, and we have some Kafka streams on OCI. My understanding is that the Oracle AI Data Platform Workbench Spark Connectors plugin goes beyond Autonomous Database and handles those too. Right?**

Right. In addition to the Autonomous Database family, the listing for this Claude Code plugin names ExaCS, Fusion ERP REST, Fusion BICC, EPM Cloud Planning, Essbase 21c, OCI Streaming (Kafka), OCI Object Storage and Apache Iceberg. For your setup, that means two Fusion entries (Fusion ERP REST and Fusion BICC), Essbase in its 21c version, and Kafka through OCI Streaming.